**Owner account also at risk: secure it, then check**

An Owner's account that could also be compromised adds two actions to a Claude Enterprise MCP tunnel compromise response once the affected tunnel is archived. First, secure that account. Second, carry out the check of each tunnel, which covers every tunnel and not just the archived one. The rest of the response continues only after the check is done.